**Invoices arrive as PDFs. What width and height do I plug into the rescale math for Claude's field boxes?**

There are no reliable numbers to plug in. Rescaling Claude's returned coordinates starts from the pixel dimensions of the image you uploaded, uses them to work out the size Claude resized it to, and divides by that size. With a PDF upload to the Claude API, pages are rasterized (converted to images) server-side at dimensions you don't control, so the starting value is missing and the approach does not apply.

To locate invoice fields, rasterize each page to an image yourself. Resize it to fit your model's resolution limits before uploading, ask Claude for pixel coordinates, and use the returned boxes directly against the image you sent.